A brand designer at an agency on the Claude Enterprise plan can choose a certain model in Chat but can't find it in another Claude product. She also sees fewer effort levels, the settings for computation per response, than a coworker does. She files a ticket saying the menus are broken.

Both differences can be normal. In every product covered by Claude Enterprise model access settings, the model picker shows only the models the member has access to. Effort levels above the organization's cap, or above a role's cap, don't appear in the effort menu, so a lower cap on her custom role would explain the shorter list.

Model availability also depends on the product. Each product supports a different set of models, and a model her organization has enabled appears only in the products that support it.